Inventors using a prior-art search tool wait far too long while its Claude agent keeps digging. An engineer wrote "please be quick" once in the prompt and wonders whether that is the whole trick.

The technique Anthropic measured has two parts. One is a statement that time matters, which can go either in the first `user` message or in the system prompt. The other is the elapsed time, shown to the agent on every request, so the harness has to include the current figure each time it calls the model.

Quality can drop. In Anthropic's tests, the average score of a single Claude Opus 5.5 agent at `medium` effort fell 4.1 points on DRACO research tasks, and the score on an internal physics set fell 3.0 points. The engineer should score the agent on real prior-art searches, with and without both changes, before adopting them.